**Q: Behind our company's LLM gateway, Claude Code auto mode keeps asking for approval or denying actions. I ran `/clear` and nothing changed. What's the fix?**

`/clear` isn't enough, because the fix ends with a restart. The prompts and denials occur when the server's auto mode checks aren't reaching your session and the API has stopped accepting Claude Code's fallback classifier requests. On v2.1.337 or later, take these steps:

1. Have the gateway pass the server's checks through. If you don't run it, ask your admin or gateway provider.
2. Remove `CLAUDE_CODE_AUTO_MODE_SERVER=0` if you set it, and remove `CLAUDE_CODE_DISABLE_EXPERIMENTAL_BETAS=1` if your gateway doesn't need it.
3. Restart Claude Code.